A writing assistant sold by subscription tracks its Claude costs per customer. The developer's accounting code records zero for any reply that was cut off by a safety classifier, reasoning that a discarded answer shouldn't cost anything. The internal totals come out too low.

On Claude Platform, a refusal partway through a stream bills the input and the output produced up to that point. Discarding the text in the app doesn't change that. The accounting code should count both parts for these streaming refusals. In the Messages API, the `message_delta` event that carries `stop_reason` `"refusal"` can also carry usage, for example `"usage":{"output_tokens":18}`. This rule applies to a refusal that comes after some output has streamed, and a refusal before any output is a separate pricing case.